**Our web tier opens Claude message threads under one service account, and a background worker continues them under another. Same organization, so fine?**

Sharing an organization isn't enough. A message thread, the Messages API beta that stores a conversation server-side, returns a 404 `thread_not_found` when the continue request comes from a different organization, workspace, user or service account than the one that created it. Your worker's separate service account falls under that rule. Use the same API key and workspace for the whole thread, and on Claude Platform on AWS use the same IAM role or user. If the worker must keep its own identity, have it send the full conversation in its own create request and continue from that response's `id`.